# Post-release review: five defects after adopting the computer toolset

A team moved its Claude API form-filling agent from the beta `computer_20251124` tool to `computer_toolset_20260801`, the client toolset in which each action, such as `left_click` or `key`, is its own member tool. The review recorded five defects.

**Every request returned 400.** Shared client code still attached the `fine-grained-tool-streaming-2025-05-14` beta header, which cannot be sent with the toolset. The team deleted it.

**Fine-grained streaming stopped on a custom tool.** No error appeared. With the header gone, each user-defined tool that needs fine-grained streaming must set `eager_input_streaming: true`, and the team had not added it.

**The dispatcher found no action.** It read `input.action`, a field that member inputs lack. A call now has this shape:

```json
{
  "type": "tool_use",
  "id": "toolu_01A9r5kQm2LxWc7vT3nZ4bJs",
  "name": "left_click",
  "toolset_name": "computer",
  "input": { "coordinate": [500, 300] }
}
```

The fix routes on `name` together with `toolset_name` and walks through all `tool_use` blocks in the response, where the old loop read only the first. Other input fields needed no change.

**Keys were pressed once.** A `key` call with `"repeat": 5` produced one press because the handler skipped fields that it did not recognize. It now honors `repeat`, an optional count from 1 to 100.

**Large screenshots were refused.** The toolset rejects a screenshot or zoom image over the model's image limits and does not downscale it. The agent now resizes before returning an image and scales Claude's coordinates back to the screen.

A reviewer also corrected the result builder. Each `tool_result` for a member call must include `"toolset_name": "computer"` and may hold only `text` and `image` content.